`claude-3-haiku-20240307` is the model ID of Claude Haiku 3. On February 19, 2026, Anthropic announced the deprecation of this model and scheduled its retirement for April 20, 2026, recommending a migration to Claude Haiku 4.5. The retirement took place on the scheduled day, and from then all requests to Claude Haiku 3 returned an error.